People who have no Customer.io account yet can make one in the course of connecting Claude to the service, so registration and connection happen together. This option belongs to the Customer.io connector in the Claude marketplace, which gives Claude read, write, and delete access to Customer.io accounts and workspaces through OAuth.